**On-demand status in the On-Call Kit's templates/routines.md**

`templates/routines.md` in the On-Call Kit (anthropics/oncall-kit) holds the routines, or standing instructions, that a human pastes into a channel for Claude. It also says where a routine is unnecessary: "on-demand answers need no standing routine." For current status, anyone can simply ask in the channel. The file's example question is:

```
@Claude what's the state of things — safe to merge?
```